A real-estate listing assistant is moving from Claude Opus 5.5 to Claude Opus 5.6, and its lighter companion feature from Claude Sonnet 5.5 to Claude Sonnet 5.6. The developer keeps a hard-coded number for the fixed tokens that each request with a property-search function adds, and needs to update it.

That number is the size of the tool use system prompt, which the Claude API includes automatically when a request uses `tools`. His requests keep the default `tool_choice` of `{"type": "auto"}`, under which Claude decides whether to call a tool. For `auto` or `none`, with at least one tool provided, the counts are:

| Model | Tokens |
| :-- | :-- |
| Claude Opus 5.6 | 285 |
| Claude Sonnet 5.6 | 285 |
| Claude Opus 5.5 | 286 |
| Claude Sonnet 5.5 | 286 |

Both upgrades change the constant from 286 to 285. Tokens for tool definitions, calls and results are counted separately.